**Question:** This is our very first rollout of the Claude Office add-in. Am I right that I can leave the version number in the generated manifest alone?

**Answer:** Yes. A first deployment can keep the template's `<Version>` value as it is. The `/claude-for-msft-365-install:manifest` command, part of the claude-for-msft-365-install plugin, tells Claude to ask one thing after the script writes `manifest.xml`: does this file replace an existing deployment? When the answer is yes, the fourth segment of `<Version>` has to be bumped past the last value you deployed. That step exists because Microsoft 365 Admin Center caches by `<Id>` plus `<Version>` and silently ignores a re-upload with the same version. With nothing deployed yet, you can skip it.